`ClientBuilder` accepts a `timeout()` that replaces the 10-minute default of the Anthropic Rust SDK (beta) for all requests. The argument is a `Duration`:

```rust
let client = ClientBuilder::from_env()
    .timeout(Duration::from_mins(1))
    .build()?;
```

A method of the same name can be chained onto an individual call, before `.await`, and then it governs that request only:

```rust
let message = client
    .messages()
    .create(params)
    .timeout(Duration::from_secs(20))
    .await?;
```

With neither setting, a Claude API request times out after 10 minutes.